**Answering Zoom's challenge to a new endpoint**

Raj administers systems for a continuing-education provider and has just pointed Zoom at a new address for event notifications. A message arrives that is not about any meeting; it carries a token, and he needs to know what to send back.

That is the `endpoint.url_validation` event. The chaining example in the partner-built Zoom plugin's REST + webhooks guide handles it first, before the signature check. It reads `payload.plainToken`, computes `encryptedToken` as the token's HMAC-SHA256 hex digest keyed with `ZOOM_WEBHOOK_SECRET`, and responds with JSON containing both values.

```js
if (req.body.event === 'endpoint.url_validation') {
  const plainToken = req.body.payload?.plainToken;
  const encryptedToken = crypto.createHmac('sha256', process.env.ZOOM_WEBHOOK_SECRET).update(plainToken).digest('hex');
  return res.json({ plainToken, encryptedToken });
}
```

Because this branch returns immediately, the validation request never reaches the signature check. All other events sent to `/webhooks/zoom` go on to signature verification.